**Q: Newbie here. Why doesn't the Vercel sandbox demo in claude-quickstarts just hand the environment key to the sandbox? Seems simpler.**

The agent inside the Vercel Sandbox runs arbitrary bash, so anything the Sandbox holds, the agent can read. The environment key is the credential used to poll the self-hosted environment's work queue, and the demo keeps it in the Vercel Function.

What the Sandbox receives is the work item's per-session `secret` and nothing else. That secret contains a sessions token scoped to that one session. If the token leaks, it cannot be used to claim another session's work, which keeps managed-agent sessions in the same environment from taking over each other's queue items.